The six Sessions IAM actions on Claude Platform on AWS are `CreateSession`, `GetSession`, `ListSessions`, `UpdateSession`, `ArchiveSession` and `DeleteSession`. Four of them authorize a single route each. `CreateSession` covers `POST /v1/sessions`, `ListSessions` covers `GET /v1/sessions`, `ArchiveSession` covers `POST /v1/sessions/{id}/archive`, and `DeleteSession` covers `DELETE /v1/sessions/{id}`. `GetSession` and `UpdateSession` each authorize several routes on an existing session.